A wedding seating planner built on the Claude API writes draft layouts, a guest-conflict list and a final seating chart for every eval case. The grader scores only the final chart, yet the developer's HTML summary shows all of it.

For a hillclimb on Claude Platform (rounds of changes, each scored on the eval), a results page beyond the standard `report.html` shows inline just one artifact, meaning a file that a run produced: the one the grade depends on. Here that is the final chart, while the drafts and conflict lists become links. One exception overrides this. When a case belongs to the test split, the cases held out from whoever proposes changes, even its final chart is never embedded, and the page links to the file instead.